Robotics labs need large amounts of synthetic data to train robots for particular tasks and settings, and building an environment to produce it usually requires physicists and engineers to handle the physics and collision geometry. One hackathon project replaces that arrangement work with dragging objects around: a scanned factory-floor machine goes into a scene, which yields data for fine-tuning a robotics model on that exact environment. Precise placement, such as a 30-centimeter nudge, was still a planned addition in June 2026. The project is Custom Universe, built at the Claude Opus 4.8 Build Day hackathon.